A bootcamp student has an access token for Zoom's REST API but is unsure where it goes in a request, and whether every call needs the same set of headers.

The meeting lifecycle examples in the Zoom plugin, a partner-built Claude plugin in anthropics/knowledge-work-plugins, follow one pattern. Each request authenticates with the header `Authorization: Bearer ACCESS_TOKEN`, where `ACCESS_TOKEN` stands for the Server-to-Server OAuth token. The calls that carry a JSON body, create and update, also send `Content-Type: application/json`. In Node.js those two calls use:

```javascript
headers: {
  'Authorization': `Bearer ${accessToken}`,
  'Content-Type': 'application/json'
}
```

Reading a meeting sends no body, so that example has only the first header:

```bash
curl "https://api.zoom.us/v2/meetings/93123456789" \
  -H "Authorization: Bearer ACCESS_TOKEN"
```